**Anthropic's crawler IP address list**

Anthropic provides a list of IP addresses for its crawlers. If a crawler has a source IP address on this list, that indicates the crawler is coming from Anthropic, which operates ClaudeBot, Claude-User and Claude-SearchBot. Blocking those addresses is not the way to opt out of crawling, since it may not work correctly or persistently; an opt-out requires modifying the site's robots.txt file.